**Retiring a duplicate Claude Code config file reversibly**

To drop one of two Claude Code config files (`.config.json` or `.claude.json`) while keeping a way back, relocate it outside its folder and don't delete it. Timing matters on either side of the move. Beforehand, hosts sharing the home directory need the version the message names or later, and no Claude Code process should be running on any of them. Afterward, launch nothing until the old path has disappeared from every host's listing. This sequence clears the message `Two Claude Code config files exist`.